**Will Claude Code tell me if the model I'm using is about to go away?**

Yes, provided your installed version knows about it. Claude Code shows a warning in two situations: when your Claude Code version lists a retirement date for the model ID you requested on your provider, and when it remaps that model to a newer one. In an interactive session, the warning appears as a notice at startup.

One example of a remap is that, by default, a session started on the Anthropic API with a Claude Opus 4 or Opus 4.1 ID such as `claude-opus-4-1` runs on the model that the `opus` alias resolves to. For the current schedule, check the published retirement dates.